**Costs that jump after every simulation**

Engineers at a robotics lab let a Claude Opus 5.6 agent tune a control algorithm over the Claude API. Each physics simulation runs for about twenty minutes, and the request that follows one no longer benefits from prompt caching. A developer is considering a background job that pings the API just to keep things warm.

The cause is timing. The prompt cache lasts 5 minutes by default, and it can expire while a command is still running. Claude Opus 5.6 can be more likely to run long commands or tests, so this gap shows up in agentic work. When commands take longer than 5 minutes, use the 1-hour cache duration, which outlasts a twenty-minute simulation. Writes to the 1-hour cache cost more, so choose it for workloads that really have these long waits.